A context window is the most tokens a Claude model can take in one request, and that total includes Claude's answer. An app that sets its own input token limit for Claude API requests therefore needs to keep the limit below the context window, leaving room for the answer. Claude Opus 5.5, for example, has a context window of 1 million tokens, so an input limit of 200,000 tokens sits well under it.